**How to read a chat and its files with the Compliance API**

These steps use Anthropic's Compliance API to move from a list of chats down to the bytes of individual files.

1. **Find the chat.** Call `GET /v1/compliance/apps/chats`. It lists chat metadata and supports filtering for targeted compliance review. Results arrive chronologically, in ascending time order by the `order_by` key, and chats that tie on that key are ordered by id.

2. **Read the conversation.** Call `GET /v1/compliance/apps/chats/{claude_chat_id}/messages` to retrieve the message history and file metadata for that chat.

3. **Inspect a file that the messages reference.** `GET /v1/compliance/apps/chats/files/{claude_file_id}` retrieves the file's metadata without downloading its content. To get the bytes, call the sibling `/content` endpoint, `GET /v1/compliance/apps/chats/files/{claude_file_id}/content`, which downloads the binary content.

4. **Inspect a file that the assistant made.** Claude-generated files, meaning files that the assistant created via tool use, have their own path. `GET /v1/compliance/apps/chats/generated-files/{claude_gen_file_id}` returns the metadata, and `GET /v1/compliance/apps/chats/generated-files/{claude_gen_file_id}/content` downloads the binary content.

Two deletion endpoints share these paths and call for care:

```
DELETE /v1/compliance/apps/chats/{claude_chat_id}
DELETE /v1/compliance/apps/chats/files/{claude_file_id}
```

The first permanently deletes the chat along with all associated messages and files. The second permanently deletes one specific file. Both are destructive operations that cannot be undone.